# Diagnosis: a self-hosted Claude Managed Agents server won't start after the switch to PostgreSQL

**Symptom.** You changed `store.backend` from `memory` to `postgres`, and the server no longer comes up. On Docker Compose, `docker compose restart cma-server` succeeds even when the server can't start, so the sign is that `docker compose ps cma-server` doesn't show `healthy`. Work through these four causes.

**1. No connection string.** `store.database_url` (`CMA_STORE__DATABASE_URL`) has no default, and `postgres` requires it. The pool, polling, migration, and encryption settings also apply only with `postgres`, so they now matter for the first time.

**2. No server API key.** On `memory`, a server without a key generated its own, saved it in a file, and logged the path. PostgreSQL mode expects you to supply `CMA_SERVER__API_KEY`. The exception is a server with `auth.refuse_server_api_key` set to `true`.

**3. No encryption key.** Credentials stored in the database are encrypted with `CMA_STORE__CREDENTIALS_ENCRYPTION_KEY`, which holds 32 random bytes in base64. The Docker Compose and Kubernetes installs set it. A server that lacks it refuses to start while `store.allow_unencrypted_credentials` has its default of `false`. Setting that to `true` lets the server start without a key and store credentials in plain text. Some deployments need the key regardless, including any on Docker Compose and any whose database has ever had one.

**4. A key in the wrong place.** Both `store.credentials_encryption_key` and `store.credentials_encryption_keys_retiring` are environment only, and either one in the YAML file blocks startup. The second, set through `CMA_STORE__CREDENTIALS_ENCRYPTION_KEYS_RETIRING`, holds earlier keys that the server can still decrypt with during a rotation. It needs the current key to be set as well.